Dana wrote a small script that should react when Claude Code runs a Bash command, but she looked for the details in the command-line arguments and found nothing useful. Her colleague is building the same check as a web service and has the same question: where does the information arrive?

Both are writing handlers for Claude Code hooks, which run automatically at lifecycle points. When an event fires and a matcher matches, Claude Code passes JSON context about the event to the handler. A command hook receives that JSON on stdin. An HTTP hook receives it as the POST request body. Dana's Bash script for a `PreToolUse` hook can read stdin with `jq`, which must be installed and on the `PATH`:

```bash
COMMAND=$(jq -er '.tool_input.command // ""')
```

The handler then inspects the input, takes action, and may return a decision. Returning one is optional.